File expiration, the section of the Claude Platform documentation at `https://platform.claude.com/docs/en/build-with-claude/files.md`, is what a developer should read before relying on Files API expiry for data handling. An expiry, set in the Claude API Go SDK with `ExpiresInSeconds` at upload, makes later messages that reference the expired file fail. It does not guarantee that the file is deleted.